**Q: Is there anything in Anthropic's claude-for-legal repo that helps with bar prep?**

Yes. The law-student plugin in Anthropic's claude-for-legal GitHub repository includes a skill named `bar-prep-questions`. It generates practice questions for the bar exam, either MBE questions or essay questions, and aims them at the student's weak subjects and bar jurisdiction. It also tracks the questions the student misses and comes back to the patterns in those misses. The skill's description says to use it when a user asks for things like "bar prep", "MBE questions", "practice essay" or "test me for the bar".